**If I ship my local server with build-mcpb, my users still have to install Node.js or Python first, don't they?**

They don't. The `build-mcpb` skill in the MCP Server Dev plugin for Claude takes a local stdio MCP (Model Context Protocol) server and packages it together with its runtime. The result is an installable MCPB bundle, the plugin's route to local machine access, and it needs neither Node.js nor Python on the user's machine. You run the skill with this command when you have a local server to package for distribution:

```
/mcp-server-dev:build-mcpb
```